**Is content capture an exporter option or a client option?**

*I've worked with OpenTelemetry for years, and I went looking on the tracer provider builder for a way to record content from the Anthropic C# SDK. Am I in the wrong place?*

Yes, the setting belongs to the client. The Anthropic C# SDK has a content mode on `AnthropicClient`, nested under `OpenTelemetry` and then `Traces`. Set `ContentMode` to `OpenTelemetryContentMode.Content` to record content in the traces:

```csharp
using Anthropic;
using Anthropic.Core;

AnthropicClient client = new()
{
    OpenTelemetry = new() { Traces = new() { ContentMode = OpenTelemetryContentMode.Content } },
};
```

`OpenTelemetryContentMode` is in the `Anthropic.Core` namespace. A tracer provider that adds `com.anthropic.sdk.csharp*` with `AddSource` still has to be registered to receive the spans.